# How to Check the Ledger and an ERP Sync with TRES Finance Reports

These steps combine guidance that the report catalog of tres-report-advisor, a skill in the TRES Finance plugin for Claude Code, gives for three reports. ERP here means the enterprise resource planning system that TRES syncs to.

1. **Choose the depth of reconciliation.** If a simple roll-forward is all that is needed, Asset Roll Forward is lighter. Otherwise export Ledger Reconciliation (`RECONCILIATION_LEDGER`, in Reconciliation Reports), which the catalog rates as the most comprehensive reconciliation and which has 5 check layers.

2. **Open the Summary tab first.** It is one of 7 Excel tabs in the report, and the catalog says to drill down only if checks fail.

3. **On a failure, move to the detail tabs.** The other six are Inventory Reconciliation, Running Token Reconciliation, Running Fiat Reconciliation, Historical Token Reconciliation, Historical Fiat Reconciliation and Roll Forward Reconciliation.

4. **Review ERP Pre-Sync before any sync.** The catalog says always to do this, so that missing accounts and wrong mappings are caught. Use the report to spot misconfigured transactions, find those lacking chart-of-accounts (COA) rules, verify debits and credits, and test rules.

5. **After the sync, export ERP Post-Sync.** ERP Pre-Sync is only the preview. ERP Post-Sync (`POST_SYNC_JOURNAL`, in ERP Reports) is the report for verifying what TRES actually sent to the ERP. Its single raw_data tab has 8 columns, including TX Hash, Date, Debit/Credit Account, Amount, Sync Status, ERP Document Number and Error Message.